Match, minor, major, missing, untracked and position are the status badges that appear when the TRES Finance plugin for Claude Code compares TRES Finance wallet balances with DeBank. Both token balances and DeFi (decentralized finance) protocol positions are included in the comparison, which produces a PDF alongside an interactive HTML report. The skill responsible is `tres-asset-balance-validation`.